Empty content, zero output tokens on the bill and a purpose that is plain from the request itself: these describe the current method of filling the Claude API prompt cache ahead of traffic. The response comes back with `content: []` and `stop_reason: "max_tokens"`, while the cache write is charged as usual on `cache_creation_input_tokens`. The previous technique, a `max_tokens: 1` request, left the caller with a one-token reply to throw away. Code that still warms the cache that way can be updated to `max_tokens: 0`, provided it avoids rejected combinations such as `stream: true`.